On November 5, 2026, Claude Enterprise organizations gained a single place to check their Claude security settings against Anthropic's recommendations. The feature launched with beta status and took the form of a new page inside Organization settings. Anthropic named it the security center, and its changelog entry listed Enterprise as the account type that the release applies to.